**Tool search on Google Cloud's Agent Platform**

On Google Cloud's Agent Platform, the Claude Agent SDK decides by model generation whether to use tool search, its on-demand loading of tool definitions. For Claude Opus 4.5, Sonnet 4.5, Haiku 4.5 and later, tool search is on by default. Earlier models get their definitions loaded upfront because their serving stacks reject the required beta header, and the `ENABLE_TOOL_SEARCH` environment variable can't override that. Before Claude Code v2.1.221, the SDK disabled tool search for all Agent Platform models unless you set `ENABLE_TOOL_SEARCH`.